In Hana's Kubernetes cluster, pods cannot look up public DNS names and can only reach the outside through a forward proxy. Her Claude apps gateway by default resolves some destinations itself, such as `provider: anthropic` upstreams, and that lookup is impossible from her pod.

Proxy-only egress, available in v2.1.277 or later, is built for this. The gateway sends hostnames to the proxy without resolving them. It also suits a proxy that refuses `CONNECT` to an IP address. The switch is the environment variable `CLAUDE_GATEWAY_PROXY_IS_EGRESS_BOUNDARY=1`.

Hana reviews the proxy's rules first. The mode should be turned on only when the proxy's allowlist is at least as strict as the gateway's own check. A proxy that connects anywhere it is asked removes the gateway's SSRF (server-side request forgery) guard for the requests it carries.